Whether a one-value field keeps its enum in Claude API Go SDK v2 (API version `2026-10-21`) depends on whether it is required. An optional one does, `BetaManagedAgentsBashToolConfigParams.Type` for instance. A required one does not, so names like these are gone:

```go
anthropic.BetaManagedAgentsTextBlockType     // enum type
anthropic.BetaManagedAgentsTextBlockTypeText // its constant
```

Such fields are nearly always `Type` on structs under `client.Beta`. Like `TextBlockParam.Type` before them, they now take a type from the `shared/constant` package.